**Four mistaken beliefs about Claude Fable 5.1**

*"A new model means rewriting every prompt and keeping every setting."* The advice runs closer to the reverse. Prompts built for Claude Fable 5 should perform well on Claude Fable 5.1 as they stand. The piece to redo is the effort sweep, the test of each effort level against your evals, because one level name stands for different amounts of thinking on different models.

*"A smaller model is always the economical option."* Claude Fable 5.1 at `low` effort often scores higher than Claude Opus and Claude Sonnet models while staying competitive with them on cost per task. Wherever you'd otherwise run a smaller model at a higher effort level, add it to the comparison. Watch search-dependent work, though: at `low`, Claude Fable 5.1 makes fewer calls to search and retrieval tools and may reply from memory.

*"A status line needs nothing beyond a prompt."* It can also need a request setting. Claude Fable 5.1's notes between tool calls, covering what it just found and what comes next, are returned as progress-update `thinking` blocks. One way to receive them is to set `thinking.display` to `"updates"`. That option is in beta and needs the `thinking-display-updates-2026-08-18` header. Your client then renders each non-empty `thinking` block as a status line.

*"If the agent is quiet, add an instruction to talk more."* Removal comes before addition. A system prompt tuned for an earlier model that updated frequently may still say something like "hold all findings for the final response." A line of that kind suppresses narration on Claude Fable 5.1, so delete it first and add a new instruction only if you still want more updates.